**The `timeout` on a background eval command**

`timeout` sets how long a background `Bash` command is allowed to run. In `/claude-api hillclimb`, the workflow that iteratively improves a Claude-powered app against a fixed eval, the runner is launched with `run_in_background: true` together with an explicit `timeout` long enough to cover the whole run. The value is in milliseconds and is normally at most 7200000 ms. Leaving it out is risky for long evals, since a background command with no `timeout` may be stopped after 30 minutes.